In a travel-booking chat, a "stop and do this instead" button bundles a halt signal and the traveler's new text into one request. It fails with status 400 when the agent session is at `requires_action`.

Claude Managed Agents (beta, header `managed-agents-2026-04-01`) restricts this combination in sessions with async tools. While the session is at `requires_action`, the API rejects a `user.message` event if the same request also carries a `user.interrupt` or a `user.define_outcome` event.

The remedy depends on which event shares the request:

* With `user.interrupt`, send the interrupt in a request of its own.
* With `user.define_outcome`, answer the calls first and define the outcome afterward.

For the booking button, that means two requests: one holding only `user.interrupt`, and a separate one holding the traveler's `user.message`.